Hebbia is an AI platform built for institutional finance. It builds research and diligence software for financial professionals, whose decisions rest on analyses spanning thousands of dense documents, where a wrong number can change the outcome of an entire deal. A "Working at the frontier" article published on claude.com on July 13, 2026 reported that Hebbia serves more than a third of the top 50 asset managers, along with tier-1 investment banks and law firms.